**Q: For my full screen MCP App in Claude I want a floating inspector that hovers over the chart when someone picks a data point. Good idea?**

Pick a different pattern, because full screen mode for MCP Apps rules out floating panels. To reveal more detail, use a collapsible sidebar, tabs, or pagination.

For your chart, a collapsible sidebar that shows the selected point's details does the inspector's job. Tabs can separate groups of details, and pagination can break up a long set of them. Dropdowns, context menus, and popover panels are also patterns to avoid in MCP Apps, since container boundaries can clip them and they can cause z-index conflicts with Claude's own UI.